`APIStatusException` (PHP), `SseException` (Java) and their counterparts are the single types through which the latest Claude API SDKs deliver error events, the errors sent after a stream has started. Every such event in a given language uses the same type:

- Python: `APIStatusError`
- TypeScript: `APIError`
- PHP: `APIStatusException`
- Java: `SseException`
- C#: `AnthropicSseException`
- Go: `*anthropic.Error`
- Rust: `StreamError::Event`